Seeing two replacement IDs listed for one retiring model, the developer of a tabletop-campaign writing tool is ready to pick whichever number she likes. Her app runs on Claude Opus 4.5 (`claude-opus-4-5-20251101`) through the Claude API.

The two options have an order. Anthropic's November 23, 2026 notice, which set January 22, 2027 as the Claude API retirement date, named Claude Opus 5.6 (`claude-opus-5-6`) as the first choice. Claude Opus 5.6 has a data retention requirement, and organizations that can't meet it were directed to Claude Opus 5.5 (`claude-opus-5-5`).

Her decision comes down to one check. She reads the Claude Opus 5.6 data retention requirement and confirms whether her organization can meet it. If it can, she sets the model to `claude-opus-5-6`. If it can't, she sets `claude-opus-5-5`. Either way, she tests campaign generation well before the retirement date.